**What does `files/_data.jsonl` leave out?**

*Question:* My Compliance API export of a Claude Data dashboard ends with `whole` set to true. Can I treat `files/_data.jsonl` as a full copy of everything stored for it?

*Answer:* No. The `whole` field on the final `end` line is `false` when records may be missing, but some content is omitted regardless. For both Claude Data dashboards (`claude_dashboards`) and Claude Motion films (`claude_motion`), the `files/_data.jsonl` file in the ZIP from the Download Code Artifact Content endpoint leaves out each person's private content, other organizations' saved results and any collection that the app doesn't export.

It also holds only the current content. Earlier versions, a dashboard's drafts, a film's other variants and uploaded files are absent too.